The router in a cycling-route planner has a branch that scrubs extra settings from a request whenever the conversation moves to another Claude model. Its author assumed that options configured for the first model would upset the second, so the branch removes the `block_binding` field and the beta header that accompanies it.

That part of the cleanup is unnecessary. `block_binding` is the beta preserved-thinking object on the Claude API, and both it and its header can stay in place across a mid-conversation model switch. The object is accepted wherever the request's `thinking` type allows it. On every Claude model that runs the check on replayed thinking blocks, that type is `adaptive`.

So the planner keeps the header, keeps `block_binding`, and sends the same `messages`, with their thinking blocks, to each model. It still needs a `thinking` setting that each model in the route accepts.